"How to ship and scale agents with Claude Managed Agents" is an Anthropic webinar, available on demand, that takes the form of a hands-on workshop. Participants build and ship a working incident-investigator agent on Anthropic's Managed Agents platform. The building happens live, on each participant's own laptop. The featured speakers are Isabella He, Applied AI at Anthropic, and Eric Liu, Product Manager at Notion.